The owner of a small dog-grooming business types "make me a form" into Claude and stops, unsure what else to say. He wants new customers to give him their details before a first appointment.

To get an interactive PDF form from Claude (a PDF whose fields can be filled in on screen), he should state four things: the kind of form, the information it should gather, the people who will complete it, and any particular fields or sections it needs. His request could read:

```
I need a new-client intake form as an interactive PDF, to be filled out
by dog owners before their first visit. Gather contact details and
information about the pet. Include an Owner section (name, phone, email)
and a Pet section (name, breed, a dropdown for coat length).
```